**Troubleshooting: a new feature is missing after you upgrade Claude Code**

*Symptom.* You upgraded Claude Code to a version that adds a feature, opened a session, and the feature isn't there.

*Likely cause.* The feature is flag-gated, meaning Claude Code enables it through feature flags fetched from Anthropic. In the first session on a version that introduces such a feature, it can be missing.

*Fix.* End the session and start Claude Code again on the same machine:

```bash
claude
```

This works as long as the first session fetched the feature flags, since Claude Code saves them locally for the next start.

*If the feature is still missing.* Some setups begin later sessions without freshly fetched flags too. Check for these two examples:

1. **Every run starts clean.** When each run begins in a CI container, or in any other environment that lacks the flags an earlier session saved, each run counts as a first session. Restarting into another clean environment repeats the same situation.
2. **A gateway token is your only credential.** If you authenticate with `ANTHROPIC_AUTH_TOKEN`, have no API key, and `ANTHROPIC_BASE_URL` points at a host other than Anthropic's, such as an LLM gateway, Claude Code has no credential with which to fetch the flags.

To see where requests are being sent, print the base URL in the shell you launch from. On macOS, Linux or WSL:

```bash
echo $ANTHROPIC_BASE_URL
```

These two cases are examples and not a complete list of setups with this behavior.